A pub-quiz question writer was built with two dials: one for how adventurous the wording gets, and one for how many tokens Claude may spend reasoning. After a switch to Claude Opus 4.8, touching either dial produces a rejected request.

The dials map to sampling parameters (`temperature`, `top_p`, `top_k`) and to `budget_tokens`, a fixed thinking budget. The Claude API returns a 400 for both on Claude Opus 4.7, Opus 4.8, Claude Opus 5, Claude Opus 5.5, Claude Opus 5.6, Claude Sonnet 5.6 and Fable 5, 5.1 and 5.2.

Each dial has its own fix. The sampling parameters are simply deleted from the request. The budget is replaced with adaptive thinking:

```json
{"thinking": {"type": "adaptive"}}
```

Both changes are needed if the request carries both, since either one alone triggers the 400.